**When a nested multiagent setting loses its stored fields**

Fields stored under one multiagent setting can fall back to their defaults even though the surrounding update is a merge. This happens in the Claude Managed Agents beta when an agent's stored `multiagent` block and the update are both `multiagent_20261001`, and one setting arrives as a different kind than the one saved. That setting is swapped out in full, while settings left out of the request keep their values. The trigger is a new `type` on the setting, for instance `{"type": "disabled"}`.